**Parameter is set, subagent stream shows no live text**

*I opened a subagent's thread stream in Claude Managed Agents with `event_deltas=["agent.message"]`. The opt-in is definitely there, yet no previews appear. What else could it be?*

The turn may never have touched that thread. Event deltas, the beta feature that previews response text during generation, cover only the thread a connection is reading. If the work ran on another thread, your connection has nothing to preview.

List the session's threads with `GET /v1/sessions/{session_id}/threads` to find the one that ran. In Python, with an existing `client` and `session`:

```python
for thread in client.beta.sessions.threads.list(session.id):
    print(thread.id, thread.parent_thread_id)
```

The primary thread has a null `parent_thread_id`, and the session-level stream previews that thread alone.